`sudo systemctl edit agent-proxy` is the command for changing a setting of Claude Code's self-hosted Agent Proxy on a VM. Under a `[Service]` line, add an `Environment=` line with the variable's whole value, then restart the proxy:

```
[Service]
Environment=SELF_HOSTED_AGENT_PROXY_LOG_LEVEL=debug
```

That line overrides the same variable in the service file. One exception applies: an `EnvironmentFile=` file overrides every `Environment=` line, so a variable set in such a file must be edited there. Use `debug` only while investigating a problem.